**The checkpoint inside an inclusion proof**

An inclusion proof is always relative to a particular checkpoint. In the Access Transparency transparency log, a beta feature served by the Compliance API, a checkpoint is a signed statement of the log's origin, tree size and root hash. The inclusion endpoint returns one with every proof:

```bash
curl --fail-with-body -sS -G \
  "https://api.anthropic.com/v1/compliance/transparency_log/inclusion" \
  --data-urlencode "leaf_index=41" \
  -H "x-api-key: $ANTHROPIC_COMPLIANCE_ACCESS_KEY" \
  -H "anthropic-version: 2026-10-21"
```

The JSON reply has four fields. `type` always reads `transparency_log_inclusion_proof`, and `leaf_index` echoes the request. `hashes` holds the audit path as base64 sibling hashes in leaf-to-root order. `checkpoint` holds the latest signed checkpoint, which is the one the path verifies against. The tree size has no field of its own, because the checkpoint carries it.

The date of the call affects what that string contains. Checkpoints served from February 5, 2027, bear two signatures, one from the ECDSA key and one from the ML-DSA-65 key. Those served earlier bear only the ECDSA signature. The ML-DSA-65 key shows up in `log_keys`, from `GET /v1/compliance/transparency_log/keys`, once it begins signing.

The tie to the latest checkpoint also explains the endpoint's `404`, which means that checkpoint does not cover the position you supplied. If the index came from an event that the Activity Feed served, a covering checkpoint follows shortly and a retry after a short delay is the right response. Any other uncovered position, such as an index the feed never issued, gets an identical `404` and might never be covered. The response does not distinguish the two situations.